Marta maintains the internal tooling for a design studio and wants a local copy of one published revision of a page her colleagues built with Claude. Her first script waited for a file size before reading anything, and it never got one.

The call she needs is the Compliance API's Download Code Artifact Version Content endpoint. It streams one version of an Artifact as the response body, in chunks, with no `Content-Length`, so her script has to read until the stream ends.

```bash
curl https://api.anthropic.com/v1/compliance/apps/code/artifacts/$ARTIFACT_ID/versions/$VERSION_ID \
    -H 'anthropic-version: 2026-10-21' \
    -H "Authorization: Bearer $ANTHROPIC_COMPLIANCE_API_KEY"
```

The copy is not everything the Artifact holds. Some Artifacts keep content outside their versions' files, such as data saved while people use them and files uploaded separately from a version. The download leaves that content out, and a ZIP archive's index, `files.json`, lists it in neither `files` nor `omitted_files`.